# Choosing Values for `event_deltas[]` on a Thread Stream

The Claude API's beta endpoint `GET /v1/sessions/{session_id}/threads/{thread_id}/stream` (Stream Session Thread Events, part of Managed Agents) can preview events before they are complete. A preview consists of streaming deltas, `event_start` and `event_delta`, and the `event_deltas[]` query parameter chooses which event types get one. Only `"agent.message"` and `"agent.thinking"` are allowed.

**You want text to appear as the agent writes it.** Request `agent.message`. The connection then streams `content_delta` fragments while the message is in progress.

**You want to indicate that the agent has started thinking.** Request `agent.thinking`. This value is start-only: it signals that extended thinking has begun, and the `agent.thinking` event itself concludes the preview. It suits a status indicator that turns on at the signal. It does not suit a panel meant to fill with thinking text piece by piece, because no stream of fragments follows the start.

**You want both.** Repeat the parameter once per type:

```
?event_deltas[]=agent.message&event_deltas[]=agent.thinking
```

Each type must be named, because the server previews only the types that the request lists.

**You only need finished content.** Leave the parameter out, since it is optional. A program that stores messages or acts on them can wait for the final event, which carries the complete content when it is produced.

One caution applies to every choice that turns previews on. Deltas are best-effort, so fragments joined together should not be treated as the authoritative message. Use them for display and rely on the final event for the full content.